Qualified Health and the University of Texas System began expanding their Claude-powered patient-identification initiative system-wide, building on results at the University of Texas Medical Branch (UTMB), where the work started in cardiology. According to Anthropic's customer story, new deployments planned by the end of 2026 are meant to help health systems across Texas identify patients eligible for evidence-based treatments in primary care, vascular, gastrointestinal, rheumatology, and neurology specialties.